**One of my pip packages expects a system package to be present. In a Claude Managed Agents environment, which installer goes first, and is it all done before the agent begins work?**

System packages come first. A Claude Managed Agents (beta) cloud environment runs the package managers in its `packages` field alphabetically: `apt`, `cargo`, `gem`, `go`, `npm`, `pip`. Because `apt` leads and `pip` is last, the `apt` entries are handled before the Python ones. The packages are installed into the sandbox before the agent uses it. In this Python SDK config fragment, `graphviz` installs ahead of `pandas`:

```python
"packages": {
    "apt": ["graphviz"],
    "pip": ["pandas"],
},
"networking": {"type": "limited", "allow_package_managers": True},
```

The `allow_package_managers` flag must be `true` when `packages` is combined with `limited` networking; otherwise the API returns a 400 error.